A drone-mapping product stitches hundreds of aerial photos into one field map. Its agent told Claude that stitching had begun, got an empty response, and left that response out of the conversation. A minute later the stitcher reports that the northern half is complete, and the developer wants to paste that into the "started" note.

With async tools on the Claude Messages API, that note is the call's first running result: the `tool_result` with `status: "running"` that answers a slow call right away. Output doesn't belong in it. A second block isn't possible either, because a `user` message holds one result per call, and this message is still the last in `messages`. The block therefore stays exactly as it is, and the northern-half news isn't sent yet. The agent keeps waiting and includes that output in the call's final result. Delivering it earlier requires sending the request again and following Claude's response with a late result.